Retrying without the `async_tools` field is the fix for a specific 400 from a Claude Managed Agents session create. It applies when async tools, which keep the agent working during tool calls, can't be granted: the caller isn't offered them, the session's configuration isn't offered them, or a model lacks support. You can recognize the case by looking at `error.details.error_code`, which holds `async_tools_unsupported`.